**Q: How does AWS sign-in work for Claude Desktop with Claude Platform on AWS, and what do I do on the AWS side as admin?**

With AWS sign-in in Claude Desktop on 3P, each person signs in through your organization's IAM Identity Center. Requests are signed with that person's own AWS credentials, so there is no shared key to hand out. Your AWS work happens in the IAM Identity Center console. Create a permission set with an inline policy that allows inference and token counting on your workspace's ARN, plus the two STS web identity token actions, `sts:TagGetWebIdentityToken` and `sts:GetWebIdentityToken`. Then assign both the permission set and the people who need access to the AWS account that holds your Claude Platform on AWS workspace.